A mistyped URL and a missing credential cannot be told apart by status code, error type or message on most of Anthropic's Compliance API. Even a request with no resource ID in it, for instance `GET /v1/compliance/activities`, gets this answer when it arrives with no key or with a key type that the API doesn't accept. Only the organization settings and Security posture endpoints return 401 `authentication_error` for that mistake. Everywhere else, both errors produce the bare 404 `not_found_error` with the message `Not found`.